The Known causes section of `test-failures.md`, the fictional worked-example triage reference in Anthropic's On-Call Kit, consists of one instruction: check `lessons.md` for entries tagged `#test-failures` before theorizing. The reference justifies this by stating that "the same three causes account for most repeats." The lookup therefore comes ahead of forming a new explanation for a CI test failure.